Overnight maintenance shuts down a nonprofit's annual-report writer, sometimes with Claude halfway through a long draft. The team wants the morning run to carry on from that point.

Resumable Messages fit, because a paused assistant turn can finish in a later request. The feature is a Claude API beta behind the header `resumption-2026-10-08`. Before the shutdown, save:

* the request, which is sent again with only the permitted fields changed
* the complete blocks from `content`, which go back in one `assistant` message
* the latest `container` ID, if a response returned one
* the last resumption token from `stop_details.resumption`

The token expires after 24 hours, so a single night is fine but a longer outage isn't. Save any incomplete text as well. It isn't sent back in `messages` when resuming with a token, but it matters if the turn has to continue without one.